**Q: We already pay for Claude through AWS. Does every employee still need a personal Claude login to use the Excel and Word add-ins?**

No. Claude's Office add-ins, known together as Claude for M365, can be deployed without individual Claude accounts when your organization uses Amazon Bedrock, Google Cloud Vertex AI, Microsoft Foundry, or an LLM gateway. In that setup the add-in connects through your organization's own infrastructure. It sends each prompt to the provider your organization has chosen, Amazon Bedrock in your case, and receives Claude's response back from that provider.

One naming note if you compare options: Microsoft Foundry was previously called Azure AI Foundry, so both names refer to the same platform.